**Briefing: Adspirer Social Ads for a Team Evaluating the Plugin**

*Listing details.* Adspirer Social Ads is a Claude plugin for Meta (Facebook and Instagram) and TikTok advertising, made by Adspirer. In the Claude marketplace it appears under Marketing, APIs and Finances. Its developer tier is Verified, a tier for plugins whose developers have had their identity verified by Anthropic.

*Analytical reach.* Adspirer's listing says the plugin can report on spend, return on ad spend (ROAS), cost per acquisition (CPA) and click-through rate (CTR). The same listing credits it with spotting creative fatigue and wasted spend, analyzing audiences and placements, researching competitors' ads and reading submissions from lead forms.

*Getting connected.* Two commands handle account access. `/setup` connects Meta Ads and TikTok Ads to Adspirer, asks the user to choose the accounts to work on, and offers an initial view of what is running. `/status` reports which Meta and TikTok ad accounts are connected and active, along with the usage left on the user's plan.

*Planning.* For paid-social strategy and campaign planning, the plugin provides the `adspirer-paid-social` skill. It plans and coordinates advertising on both platforms through Adspirer, and it also suits tasks that cross reporting, creative and optimization.

*Tool handling.* The `adspirer-social-ads-tools` skill finds and calls the Meta and TikTok advertising tools available over the Adspirer Social Ads connection. It is meant to be used ahead of tool calls, to check schemas, pick a read or a write operation, and deal with errors.